**Adding a token command to a plugin entry**

Giving one plugin in a Claude Code marketplace its own token-minting command takes two fields on its `marketplace.json` entry. The first is `headersHelper`, placed at the same level as `source` and supported from v2.1.238. The second is `strict`, which Claude Code requires to be `false` on every entry that carries such a command.

```json
{
  "name": "my-plugin",
  "strict": false,
  "source": {
    "source": "archive",
    "url": "https://registry.example.com/plugins/my-plugin-2.1.0.zip"
  },
  "headersHelper": "/opt/bin/mint-registry-token.sh"
}
```